**Can my GKE cluster sit on a VPC peered to the database's VPC?**

*Our GKE cluster has its own VPC, which we've peered with the one holding Cloud SQL. That's enough for Claude apps gateway to reach Postgres, right?*

No. In the Google Cloud example deployment of Claude apps gateway, the GKE cluster must be on the same VPC as the Cloud SQL for PostgreSQL instance so that pods can reach the database's private IP. Peering alone fails because Cloud SQL private IP is itself a peered network and peering is non-transitive, so traffic can't cross your peering and then that one.

To create a new cluster on the right network, pass these flags to `gcloud container clusters create`, where `$VPC` is the VPC created for Cloud SQL:

```bash
--network="$VPC" --subnetwork=cc-gateway-subnet
```

This setup is a working example for customer-managed infrastructure, not a supported production deployment.